**I normally launch `claude` with flags for a local plugin and some MCP servers. If I use agent view instead, how do my dispatched sessions get them?**

Pass the same flags to `claude agents`, the command that opens Claude Code's agent view (a research preview screen for dispatching and managing background sessions). It accepts the configuration flags that `claude` accepts for loading settings, plugins, MCP servers, and additional directories. Every one of those flags is passed through to the sessions you dispatch from that view, so a plugin or MCP server loaded this way is available in them. Three of the flags, `--settings`, `--setting-sources`, and `--plugin-dir`, also apply to agent view itself.

```bash
claude agents --plugin-dir ./my-plugin --mcp-config ./servers.json
```